**log-call-happy-path.md (crm-autopilot skill)**

`log-call-happy-path.md` is a worked example belonging to the crm-autopilot skill in Anthropic's small-business plugin. It sits in the GitHub repository anthropics/knowledge-work-plugins at `small-business/skills/crm-autopilot/reference/examples/log-call-happy-path.md`. Titled "Example: log a call with a missing contact", it walks through the skill's call path, which logs a finished calendar meeting to HubSpot. The calendar event has three attendees, and one of them is not in HubSpot yet. Sarah Lin, Ben Rivera, Acme and the "Acme Q2 Expansion" deal are made-up sample data.